business-context-conflict-freshness is the auditing skill in Business Context Skills - Automations.app, a Claude marketplace plugin. As its listing describes it, the skill examines business definitions, targets and notes, checking them for conflicting scope, approval, version and effective dates. It also drafts a resolution plan for the conflicts.